**Q: I like that Claude remembers my preferences, but I'm about to try a throwaway experiment and don't want it learning from that. Do I have to switch memory off in Settings and back on afterward?**

There is a per-task option, so you can leave Settings alone. In Claude Desktop on third-party (3P), where sessions run on the device, start a new task, open the **+** menu in the message box, and turn off **Memory**. Claude then neither uses nor updates its memory notes in that task.

If your experiment is a chat, the same steps work for a new chat in Claude Desktop 20.3155.0 or later. In both cases, the option is for a new task or a new chat.